A rate increase that a business owner never accepted often leaves just one visible trace: a recurring bill that differs from the previous one. To catch it, a change of more than 10% from the prior period triggers a flag on the bill. That 10% check is an instruction to Claude in the coding rules of the ap-processor skill in Anthropic's small-business plugin.